Yusuf manages desktops for a retail chain with a mix of updated and older machines. He wants to keep packaged servers that ship inside plugins from starting. Plugins bundle such servers as `.mcpb` or `.dxt` files, and the right key in Claude Desktop on third-party (3P) depends on the version.

In Claude Desktop 20.10192.0 or later, either of two settings keeps the app from starting them, in the organization's own plugins too:

* `isDesktopExtensionEnabled` set to `false`. Leaving the key unset doesn't stop plugins' files.
* `isDesktopExtensionSignatureRequired` set to `true`, which stops signed files in plugins too.

Before Claude Desktop 20.10192.0, these two keys don't stop a plugin's `.mcpb` or `.dxt` files. For devices on those versions, Yusuf uses `isLocalDevMcpEnabled` or `allowedPluginMcpServers` instead.